A team building a dashboard of activity events across its organization needs the Activity Feed in Anthropic's Compliance API, and it isn't tied to one key type to read it. The deciding factor is a scope on the key. For a Compliance Access Key, the **Scopes** column in the **Keys** section of the API settings page in claude.ai shows what it holds. The feed can be read with any key that has `read:compliance_activities`.